**Hook events for subagents, tasks and teams**

Five Claude Code hook events track delegated and shared work:

- `SubagentStart` fires when a subagent is spawned. Subagents run tasks in isolated contexts.
- `SubagentStop` fires when a subagent finishes.
- `TaskCreated` fires when a task is being created via `TaskCreate`.
- `TaskCompleted` fires when a task is being marked as completed.
- `TeammateIdle` fires when a teammate in an agent team is about to go idle.